**Canopy build plan: micro-interactions**

Under the heading of micro-interactions, meaning small animated responses to user actions, the Canopy build plan gives each effect a duration. Button hover scales to 1.02 (150ms) and button click scales to 0.98 (100ms). Hovering over a card lifts it (200ms), and checking a checkbox draws in the checkmark (200ms). Dropdowns open with a fade and slide down (150ms), while toast notifications slide in from the top (300ms). The plan is `prompts/canopy/BUILD_PLAN.md`, which specifies the JIRA-like Canopy app in Anthropic's archived `riv2025-long-horizon-coding-agent-demo` repository.